**Editing a limit that was raised automatically**

Suppose a Claude Enterprise member's per-user spend limit was raised by automatic approval and has not yet reverted. Writing the identical amount changes nothing about the raise, so the limit reverts as before. Writing any other amount, whether in claude.ai or through the Claude API, cancels the raise permanently: no revert follows, and restoring the raised figure afterward does not bring it back. A fresh raise can begin on that limit with an automatic approval in a later period. The cancellation shows as `null` in the limit's `auto_raise` field.